Before every coding session, Hana, who builds a mobile game on weekends, pastes a paragraph of background into Claude Code so that Claude knows where the project stands. She is tired of the ritual and sometimes forgets it.

The Remember plugin for Claude Code removes that step. On session start, it automatically injects relevant memory into Claude's context, the information Claude has to work with during the session. That memory comes from Hana's earlier sessions, which Remember has captured and compressed through Claude Haiku into tiered daily logs. There is no command to run for the loading. After the plugin is installed, Hana starts a new Claude Code session and Claude already has context from her previous work, such as the files she changed, the decisions she made and where she left off.